**Group DMs in Claude Tag have no settings of their own**

Group DMs in Slack can't be configured separately in Claude Tag. An admin can't attach an access bundle to one group DM and can't turn Claude off in one. No switch covers group DMs as a class either: stopping Claude from answering in them means also stopping it in one-to-one DMs or in the workspace's channels. Work done in a group DM bills to the organization.